A language-learning company's release script updates four alert receivers in parallel to save time. Now and then one update returns `409`, and a manual rerun succeeds.

The receivers are organization webhook endpoints on the Claude API, a beta that uses the `anthropic-beta: webhooks-2026-10-07` header. A request returns `409` when another request changed the organization's endpoints at the same time, and the fix is to retry the request. Because the condition concerns the organization's endpoints as a group, the script should expect it even when each update targets a different `webhook_endpoint_id`.

The developer adds a retry around `POST /v1/organizations/webhooks/{webhook_endpoint_id}`, and can also send the updates one after another so they don't collide with each other. The retry needs a cap, since `409` has a second cause: a request that would make two enabled endpoints share a URL. That case needs a different `url` or a disabled duplicate.